A monitoring script at Ravi's e-commerce company looks up jobs in a self-hosted environment and logs nothing but "400" when a lookup fails. Ravi can't tell one cause from another, because the script throws the response body away.

The Claude API's beta Get Work Item endpoint, `GET /v1/environments/{environment_id}/work/{work_id}`, lists two specific error codes, and they share HTTP status 400:

- `claude_code_key_creator_not_member`
- `organization_on_hold`

Each code arrives in the response body as the value of `error.details.error_code`. Since the status is identical for both, Ravi should have the script parse the body and log that field. His handler also needs a fallback branch, because this endpoint, like any method of the API, can return the general HTTP errors in addition to those two codes.